The `audience` matcher of an Anthropic federation rule is set to `https://api.anthropic.com` when the rule covers SPIFFE workloads under Workload Identity Federation (WIF). The matcher corresponds to the `aud` claim of the JWT-SVID, the signed JSON Web Token that carries a workload's SPIFFE identity. The workload must request this exact audience every time it fetches a JWT-SVID for Claude API authentication, so the token and the rule name one value. That value is the same whether SPIRE or another SPIFFE-conformant issuer produces the token.